Zoom Rivet's `videosdk` module features in one of the scenarios listed by the `rivet-sdk` skill of the Zoom plugin for Claude: a Video SDK telemetry backend that uses the module's event stream and API surfaces. The same list includes an ISV orchestration layer with tenant-aware token storage and per-module webhooks. Rivet is a Node.js server framework for Zoom integrations, and the plugin is partner-built.